Core Maintainers hold four decisions under SEP-2596 (created 2026-04-17), the feature lifecycle policy of the Model Context Protocol (MCP). They approve deprecation SEPs, approve extension or restoration SEPs, approve expedited removals, and decide removals during release preparation. All four follow the governance decision process. Lead Maintainers keep veto authority over each of these approvals, as they do for all Core Maintainer decisions.